`/status` in Claude Code confirms that managed settings for the Claude Enterprise HIPAA configuration loaded on a computer. On a computer that has the settings, run `claude`, sign in with a Claude Enterprise account, and enter `/status`. Two lines matter. `Setting sources` should list `Enterprise managed settings` followed by the source in parentheses, such as `(file)`. `Allowed providers` should read `Anthropic API (managed allowedProviders)`. If the first line omits managed settings or the second line is missing, check whether the policy is in force.